"Candidates set aside" is section 8 of the dossier template in binder-gauntlet, Anthropic's skill for designing and checking de novo miniprotein binders. It takes the form of a table with four pieces of information for each entry: the candidate, the check it failed, the number, and what replaced it. The dossier's Summary separately states how many candidates were set aside and the commonest reason.